So that a program on a Windows PC can find your Claude API sign-in, launch it in the same place you signed in. If that sign-in happened in Windows Subsystem for Linux (WSL), the program belongs in WSL as well. WSL is where a Windows user can install the `ant` CLI, using `curl -fsSL https://platform.claude.com/install/ant.sh | sh`, before running `ant auth login`.